**YAML for an agent that has no need of the web**

Only agents whose work requires the web, such as a research agent, should have the two web tools switched on. When you write a YAML body for the beta Claude API command `ant beta:agents create`, that choice is made per tool in `configs:`, inside the built-in toolset entry `agent_toolset_20260401`. An agent that doesn't need the web looks like this:

```yaml
tools:
  - type: agent_toolset_20260401
    default_config: {permission_policy: {type: auto}}
    configs:
      - {name: web_fetch, enabled: false}
      - {name: web_search, enabled: false}
```

A research agent uses the same entry with `enabled: true` on `web_fetch` and `web_search`.